Vouch, a plugin in the Claude plugin marketplace, lists ten components in two groups under the heading "What's included". The first group has seven: `vouch-init`, `vouch-promote`, `vouch-resume`, `vouch-run`, `vouch-status`, `vouch-verify` and `vouch-witness`. The second group has three: `vouch-adversary`, `vouch-judge` and `vouch-stage`.